**Design note: Claude Code and Cowork in a HIPAA-enabled Enterprise organization**

Coverage for Claude Code and Cowork is a second step. Enabling HIPAA on a Claude Enterprise plan doesn't by itself put either product under the Business Associate Agreement (BAA). The organization's Primary Owner must also apply the HIPAA configuration to Claude Code (local mode) and Cowork (local mode). At present only organizations with an Anthropic account team can get this configuration, which is described in "Unified Claude Coverage for HIPAA customers."

**Terms.** Claude Code (local mode) is Claude Code in the terminal and in the Code tab of Claude Desktop. Cowork (local mode) is Cowork in Claude Desktop.

**Before the configuration is applied**

- Cowork is available but not covered by the BAA.
- Claude Code is covered only with zero data retention (ZDR) enabled, and ZDR is available on qualified accounts only.
- Claude Code without ZDR is available but not covered.

**After the configuration is applied**

- The BAA covers Claude Code (local mode) and Cowork (local mode).
- Cloud features such as Claude Code cloud sessions, Claude Code Remote Control, and Cowork in the cloud aren't available.
- The Primary Owner can't remove the configuration.

**Consequences for planning.** In the first state, members can use products that the BAA doesn't cover, and protected health information (PHI) must not be used with any uncovered product. In the second state, the organization gains coverage for the terminal and Claude Desktop and loses the cloud features. Because the Primary Owner can't remove the configuration, any workflow that relies on cloud sessions, Remote Control, or Cowork in the cloud should be identified before it is applied.